Lucía, a computer science student, is building a document server for a class project. She wants one reusable set of instructions that rewrites any chosen document in Markdown, and she needs to know the exact shape of the code, including how to explain what the input means.

A prompt in a Python Model Context Protocol (MCP) server does this. An MCP prompt is a pre-written instruction template, and its definition looks like this:

```python
@mcp.prompt(
    name="format",
    description="Rewrites the contents of the document in Markdown format."
)
def format_document(
    doc_id: str = Field(description="Id of the document to format")
) -> list[base.Message]:
    # Return a list of messages
```

The decorator carries the prompt's name and description. Each argument, here `doc_id`, is described with `Field(description=...)`. The return type is `list[base.Message]`, so she also adds `from mcp.server.fastmcp.prompts import base` and replaces the comment with code that returns her messages.